"Thinking about severity" is a part of the checklists for the `incident-investigate` skill in Anthropic's claude-tag-oncall plugin. It lists four questions for Claude to ask, roughly in this order: "How broad is the user impact?", "Is it growing?", "Is data, money, or safety at risk?", and "Is there a workaround, and is margin left?" They serve for reasoning towards a severity guess; a team's own levels in the oncall memory take precedence over them.